**Codebase scans and change scans compared in Claude Security reports**

The Claude Security plugin for Claude Code can scan a whole repository or review a change (a changes or commit scan). Its report spec makes CLAUDE-SECURITY-RESULTS.md differ between the two.

| Topic | Whole-repository scan | Changes or commit scan |
|---|---|---|
| Target | The repository, with every top-level directory scanned or explicitly skipped | The change, and the report says the change was reviewed rather than the repository |
| coverage.completenessCheckOutcome | "checked", "partial" or "not-checkable", or "not-applicable" for a low-effort run with no inventory | "not-applicable" |
| "Link to the change" line in a finding | Omitted | Names by file:line the changed line that takes part in the attack, never quoting it (left out for hard-coded credential findings) |
| Basis for dropping the memory-safety lens | The inventory's language | The changed files' extensions |

A change review has a narrower promise. A flaw the change takes no part in is out of scope and left to a codebase scan, and entries of coverage.preExisting are listed as candidates the panel judged real but predating the change. The value in coverage.researchEffort is the effort asked for, not measured, because the model's runtime may apply its own.

The last table row concerns coverage.prunedBuckets. An entry there is a group's name followed by ":memory-and-unsafe", and it means none of that group's researchers was asked about memory-safety bugs. The workflow made that decision from language alone, before briefing them, because it took the code to be all in managed languages.

Other finding fields are shared by both modes: Impact, Where, What, Exploit scenario, Preconditions, Fix and Verification.